On Bun (the Anthropic TypeScript SDK supports Bun 1.0 or later), pointing Claude API requests at a proxy involves no agent or HTTP client object of the kind that Node.js and Deno need. You write the address as a string while constructing the SDK client. For a proxy on local port 8888:

```typescript
const client = new Anthropic({ fetchOptions: { proxy: "http://localhost:8888" } });
```

The setting that holds the address is `proxy`, one level down inside `fetchOptions`.